**Checklist before the first Claude Tag resource is applied**

Managing Claude's Slack settings from Terraform (through the beta Claude Tag API, for Claude Enterprise organizations only) depends on these preparations:

- Meet the prerequisites of the Claude Tag API.
- Install Anthropic's Terraform provider.
- Identify your Claude Enterprise organization by putting its ID in the provider block, under `organization_id`.
- Supply an Enterprise Admin API key with the `read:claude_tag` scope, adding `write:claude_tag` so that changes can be applied.
- Place that key in the environment variable the provider reads, `ANTHROPIC_API_KEY`.